# Choosing the shape of a usage or cost report by project

Before picking a report shape, confirm that the feature applies to you. Grouping by project and grouping by project tag in the Usage and Cost Analytics API are both in beta, and only Claude Enterprise organizations with access to project tags can use them. A project tag is a label on a claude.ai project, with a key such as `cost_code` and a value such as `CC-4410`. A Claude Console organization breaks down cost by workspace instead.

This Python SDK request is the starting point:

```python
client = anthropic.Anthropic()

rows = client.beta.organization.analytics.cost.list(
    starting_at="2026-11-01T00:00:00Z",
    ending_at="2026-12-01T00:00:00Z",
    group_by=["claude_project_id", "tags.claude_project[cost_code]"],
    limit=1000,
)
```

Each question below calls for one change to it.

**How much does each cost code owe?** Remove `claude_project_id` from `group_by`, and each tag value gets one total.

**Which projects cost the most?** Remove `tags.claude_project[cost_code]`, and each project gets one total.

**What did one project or one code spend?** Add a project filter or a project tag filter, which limits the rows to that project or code.

**How did spend move from day to day?** Set `time_bucket_width` to `1d`. Java and PHP call the parameter `timeBucketWidth`, while C# and Go call it `TimeBucketWidth`.

**How many tokens were used?** Keep the parameters and call the usage endpoint. Read `usage` from its rows where you would have read `cost`, or `Usage` in place of `Cost` in C# and Go.

The base request and all five variations can span 31 days at most, which fits any calendar month. Time buckets shorter than a day and other dimensions fall under separate limits for grouping by project or project tag.